**Get Chat Project Usage isn't returning IDs for our newer claude.ai projects. I thought it covered everything?**

It covers classic projects. The Claude Enterprise Analytics API has a separate call for projects in the new projects experience:

```
GET /v1/organizations/analytics/projects
```

Use both calls if your organization has both kinds of project. Each one puts the ID in `project_id`, and each lists projects with activity in the period you ask for. For classic projects, that means chat activity, so a classic project without chats in the period is left out.

Both calls need the Analytics API turned on and the `read:analytics` scope. The IDs can then go to the project tag endpoints, a beta feature with the header `ce-project-tags-2026-10-09`.